The best human-agent teams, as described in the Claude Academy course "Building Effective Human-Agent Teams," run on very intentional team practices and norms. A human-agent team is one in which people and AI agents share the work. The strongest of these teams have four things in place: clear roles, a written north star that states the goal, the right information access, and trust.